**Welcome note to a new data engineer: how our Anthropic analytics access is arranged**

Hi Dana,

Before your first ticket, here is why our secrets manager holds two Anthropic analytics credentials instead of one.

Our company builds on the Claude Platform through a Claude Console organization, and it also has a Claude Enterprise organization. Anthropic gives each of those its own product analytics API. For the Console side we call the Claude Code Analytics API, a part of the Admin API that returns Claude Code productivity figures per user and per day. For the Enterprise side we call the Claude Enterprise Analytics API, which reports engagement, adoption and cost for the whole organization across chat, projects, Claude Code and more.

You will find both listed under the Admin API reference, which makes them look like one product. They are separate APIs. An organization like ours can provision both keys and ask each API for its own data, and that is what we did.

The first credential is a Console Admin API key. An organization admin makes it on the Admin keys page of the Claude Console (https://platform.claude.com/keys/admin-keys). Calling the Claude Code Analytics API costs nothing for Claude Console organizations on the Claude API, though the organization does need access to the Admin API.

The second credential is an Analytics API key, made in claude.ai. Nobody except the primary owner of the Claude Enterprise organization can create one, and the same person is the only one who can turn the Analytics API on. Send requests for a new Analytics API key to the primary owner, and requests for a new Console Admin API key to an organization admin.

See you Monday,
Rafael